Anthropic's proposal-builder skill, in the Small Business plugin, has a gotchas file that calls for an explicit "not included" section in a proposal. That section lists what a reasonable customer might assume is covered and isn't. The file's reasoning is that scope disputes are the single largest source of lost margin in service businesses, and that every one of them starts with something nobody wrote down. By the file's account, the list costs three lines and prevents the argument entirely.